`is_error` is the setting on a `tool_result` block that your code uses when it refuses a memory tool command in the Claude API, for example because the path leads outside the memory folder. Send the error back to Claude in a `tool_result` with `is_error` set to true. In the error message, name only the path that Claude sent. Doing so ensures that the real location of your files never appears in the conversation.